**The Tool Use Loop: Who Does What**

Tool use lets Claude, called through the API (for example on Google Cloud's Vertex AI), ask an application to run a function and then use the output in its answer. Claude only requests the call. The developer's own code executes the function and returns what it produced, and that return trip completes the workflow by giving Claude the information it asked for.

Two kinds of content block carry the exchange. A *tool use block* is Claude's request: it has an ID and the input for the function. A *tool result block* is the developer's reply. It is marked `"type": "tool_result"` and has three properties, `tool_use_id`, `content` and `is_error`:

```python
{
    "type": "tool_result",
    "tool_use_id": response.content[1].id,
    "content": "12:47:13",
    "is_error": False
}
```

In this Python example, `response` is Claude's earlier reply and `response.content[1]` is the tool use block within it.

The whole process has five steps:

1. The user asks a question that requires a tool, such as "What's the current time?"
2. Claude responds with a tool use block.
3. The developer executes the requested function.
4. The developer sends a follow-up request containing the tool result.
5. Claude gives a final answer that draws on the tool output.

Steps 3 and 4 both belong to the application. The request in step 4 carries three things: the full message history, the tool result block and the tool schema, which is the definition of the tool given to Claude. Once Claude has them, it replies with a regular text message that incorporates the information from the tool execution, in this case the time 12:47:13.